**Q: My model has three years of projections and just a base case. That should be enough to pass the pre-assembly check in Anthropic's initiating-coverage skill, shouldn't it?**

It would fall short on two items. The checklist for Task 5 (Report Assembly) of the initiating-coverage skill, in the financial-services repository, verifies that the Task 2 financial model has 5 years of projections and that Bull, Base and Bear scenarios all exist. It also confirms that the model exists and can be opened, that the revenue-by-product table is complete at 20-30 rows, and that the revenue-by-geography table is complete at 15-20 rows. A failed check means stopping and finishing Task 2 first.